**Q: My plugin's README is one sentence and a big install snippet. Is that enough for the Claude plugin directory?**

Probably not. Validation in the developer portal at claude.ai/directory/manage requires a README of at least 40 words, and words inside code blocks aren't counted, so your snippet adds nothing to the total. A README under the minimum blocks the plugin with **README too short**, and having none blocks it with **README missing**.

Put the file in the plugin folder, meaning the folder that contains `.claude-plugin/plugin.json`, and preferably name it `README.md`. The directory displays the README as your listing's description, so write it for the people browsing the directory. Running `claude plugin validate` locally won't catch this problem, because that command doesn't check directory requirements.